The Railway connector is listed in the Claude marketplace with the description "Deploy, manage, and debug your apps and infrastructure on Railway." It lets Claude work directly with a user's Railway workspaces. In practice, Claude can take actions such as creating projects and deploying services, and it can also look up information such as an environment's live status or a service's logs.